**I want to show Claude's text as it streams and still end up with the whole message object. Do I need to stitch the events together myself in TypeScript?**

The Anthropic TypeScript SDK does the stitching for you through its streaming helper, `client.messages.stream(...)`. It offers event handlers and accumulation, meaning that it builds up the final message while the stream runs:

```typescript
const client = new Anthropic();

const stream = client.messages
  .stream({
    model: "claude-opus-5-6",
    max_tokens: 1024,
    messages: [{ role: "user", content: "Say hello there!" }]
  })
  .on("text", (text) => {
    console.log(text);
  });

const message = await stream.finalMessage();
console.log(message);
```

The callback attached with `.on("text", ...)` receives text as it arrives, which covers your live display. Awaiting `stream.finalMessage()` then hands you the complete message.